**Q: Junior dev here. I've got diff results and some suspicious code lines from our Claude preserved-thinking audit. What do I write down for each?**

Make one record for every pair-diff verdict (the result of comparing two consecutive requests) and for every code lead that has been confirmed. A lead from a scan is unconfirmed until the pair diff or the Claude API's response backs it up. Each record holds four things:

1. The `pattern`, which is the cause in the API's words.
2. The site in the code that makes the edit.
3. The traffic class it occurs on.
4. Whether the edit is deliberate or accidental.

The last item drives the fix: accidental edits get removed, while deliberate ones move to an append-only form or, if none exists yet, are measured and decided.